A gateway between Claude Code and Amazon Bedrock may return a streaming response with no `Content-Type` header or an empty one. If the response is otherwise unmodified, nothing needs changing: Claude Code's default is to treat it as Amazon Bedrock's binary event stream, so streaming keeps working. The case is different for a gateway that also re-emits the stream as server-sent events. For that gateway, and only that kind, set `CLAUDE_CODE_DISABLE_BEDROCK_CONTENT_TYPE_DEFAULT` to `1` (Claude Code v2.1.239 or later) so that the body is read as server-sent events.

```bash
export CLAUDE_CODE_DISABLE_BEDROCK_CONTENT_TYPE_DEFAULT=1
claude
```